**`budget_tokens` and `output_config.effort` compared**

`budget_tokens` and `output_config.effort` both govern thinking depth on the Claude API, each in its own mode. The first sits inside `thinking` and belongs to extended thinking (`"enabled"`). The second belongs to adaptive thinking (`"adaptive"`). When migrating, don't translate the former into the latter: an old budget should not decide the new level. Begin with the effort level recommended for the model you call, such as Claude Sonnet 4.6, then compare levels on your own evaluations and keep the one they support.